Judging whether a message is processed too early requires knowing the required order, and evidence for that order varies in strength. A copy of the protocol's written definition inside the target earns the label spec-verified, since fetching documentation or reading outside the target is barred. Quoting the definition from knowledge gives spec-recalled, and inferring order from state enums, assertions, comments or symmetric-peer handling gives code-reconstructed; both are flagged as weaker. Lacking any definition or declared intent, a message type is unconstrained. This labeling scheme belongs to the Claude Security plugin's Early Reachability Audit.